A device that was remotely signed out of a Claude account needs a fresh login to get back in, yet Claude Code on that device keeps its login. This is the result of terminating a session in the Active sessions list under Settings > Account. Separately, an Apple Watch needs no manual login afterward, because being near the user's iPhone signs it in again.